A plugin removed from Claude in Slack can return if a pipeline still sends a list containing it, so that list gets cleaned first. Finding where the plugin lives comes next, by listing all Bundles and reading their plugin lists, followed by removal from each match. Some Bundles can't be changed by API and need claude.ai, as do attachments elsewhere in Slack. The listing, reading, and removing steps use the Bundle endpoints of the beta Claude Tag API, restricted to Claude Enterprise organizations.